**Trade secrets and sensitive personal data in a production**

Protecting sensitive client information shapes what a lawyer chooses to upload for analysis. If a matter contains trade secrets, highly sensitive personal data or other truly confidential material, one option to weigh is removing those details through redaction first. Another is limiting the analysis to the parts of discovery that aren't sensitive. Either choice is made before the documents are handed to Claude.